The 400 error whose message includes `` `status` and `is_error` cannot be sent together `` flags a single `tool_result` block that carries both fields in a Claude Messages API request with async tools. The value of `is_error` makes no difference, since `is_error: false` triggers the error just as `true` does. The repair is to delete `is_error` and leave `status` in place. When the tool call failed, `status` takes the value `"failed"`, and `content` states in text what failed.

```json
{
  "type": "tool_result",
  "tool_use_id": "<id of the call>",
  "status": "failed",
  "content": [{"type": "text", "text": "The export job stopped: disk full."}]
}
```